# Worked Example: One Deal Desk Session, Route by Route

This walkthrough follows a session through the finished `solution/` app of Deal Desk, a chat-first UI over a multi-agent M&A research team built on the Claude Managed Agents API. Deal Desk is unmaintained workshop sample code in anthropics/cwc-workshops that takes no contributions, and its companies and financials are all fictitious.

**A session is created.** The handler in `app/api/sessions/route.ts` calls `sessions.create` with an agent, an environment, resources and a vault. The same file also implements `sessions.list`.

**The user asks for research.** A request about one of the fictional target companies goes through `app/api/steer/[id]/route.ts`, which uses `events.send` to deliver a `user.message` event. If the user defines an outcome inline, that route sends `user.define_outcome` as well.

**Events flow back.** The route `app/api/stream/[id]/route.ts` joins `sessions.events.list` with `events.stream` and passes events to the UI as server-sent events (SSE). Encoding, deduplication and the error-event bridge come from `lib/sse.ts`.

**A gated tool call appears.** Some tool calls are gated, and the UI lets the user confirm them. The confirmation travels through `app/api/confirm/[id]/route.ts`, which also calls `events.send`, this time with a `user.tool_confirmation` event.

**The session is fetched or removed.** Operations on a single session live in `app/api/session/[id]/route.ts`, which implements `sessions.retrieve` and `sessions.delete`.